**What do I end up writing in the ethics exercise of Claude Academy's AI Fluency for K-12 Educators?**

You draft three commitments in your own words, keeping in mind the ethical tension you named earlier in the exercise, such as dependency or bias.

1. The decisions you will not delegate to AI, in order to protect against that concern. Examples are final judgment, relational feedback and high-stakes evaluation.
2. The situations where AI is useful to you or your students without worsening that tension, for example to practice, explore ideas or get unstuck.
3. The action you will take when you're unsure whether an AI use is ethical.

Together these form a personal ethical stance, which the course asks you to revisit as your students, context and tools change.